Step 6, Risk Assessment, in Task 1 (Company Research) of Anthropic's initiating-coverage skill tells Claude to identify 8-12 distinct risks and to cover all four risk categories. The categories are listed with their own ranges: company-specific (4-6 risks), industry/market (3-4), financial (2-3) and macroeconomic (2-3). Each risk receives a description of 50-100 words. The skill is part of the equity-research plugin in Anthropic's financial-services repository on GitHub.